Tomás, a developer at a language school, has to schedule an online class that meets on several days each week and stops after a set number of lessons. He needs to know how to describe that rhythm to Zoom.

The answer is the `recurrence` object, the part of a recurring meeting that holds its repeat schedule. The meeting lifecycle example in the Zoom plugin, found in Anthropic's knowledge-work-plugins repository, shows a weekly one:

```javascript
recurrence: {
  type: 2,  // Weekly
  repeat_interval: 1,
  weekly_days: '1,3,5',
  end_times: 20  // 20 occurrences
}
```

Inside this object, `type: 2` means weekly, and the sample pairs it with `repeat_interval: 1`. The days go in `weekly_days` as one comma-separated string of day numbers, here `'1,3,5'`. The count of occurrences goes in `end_times`, which the sample sets to 20. Tomás places the object inside a meeting of `type: 8` (recurring with fixed time) and swaps in his own lesson count.